# Troubleshooting: entries in `errors` after `setMcpServers()` (TypeScript Agent SDK)

The `McpSetServersResult` from `setMcpServers()` has an `errors` record that maps MCP server names to messages, next to the `added` and `removed` name lists.

**A server is in both `added` and `errors`.**
This is expected for a failed connection. `added` lists the servers Claude Code added or replaced, connected or not. The failure text is under `errors`, and `mcpServerStatus()` shows a `failed` row. Before Claude Code v2.1.257, a server whose connection attempt threw was reported only under `errors`, so check the version if such a name is missing from `added`.

**The name belongs to a built-in server.**
When a call names a built-in server that the CLI started at startup, Claude Code drops that entry and reports it in `errors`. Remove the entry from the call.

**The message is `Blocked by enterprise policy (allowedMcpServers/deniedMcpServers)`.**
Policy refused the server, and it isn't in `added`. Either a `deniedMcpServers` entry matches it, or an `allowedMcpServers` list is set and leaves it out. The fix depends on where the list lives:

- In a settings file that the application loads through `settingSources`: edit the file.
- In managed settings: ask your administrators to change it.

**The message is `Blocked by enterprise managed policy`.**
This is also a refusal by policy, although it looks like a connection failure: the server is in `added` and has a `failed` row in `mcpServerStatus()`. Ask an administrator which policy blocks it.

For any value that starts with `Blocked by enterprise`, the cause is policy and not the connection attempt.